`/pre-meeting`, the review-prep skill in Anthropic's Claude for Financial Advisors plugin, tells Claude never to save a portfolio built on positions the advisor didn't supply. A save to the portfolio analytics platform may carry only the portfolio platform's holdings, the custodian's holdings where the custodian supplies the shared figures, or an upload or paste from the advisor, along with any proxy or exclusion the advisor named for a position that wouldn't resolve. Stand-in, sample and illustrative positions are barred under any name, however clearly labelled. If none of the household's own holdings are in hand, Claude is to omit the analytics and say so.